Aaron Dignan and Chase Adams, the two Rocket Money leaders building the financial agent Rowan, arrived after years of building an AI automation platform together. That work meant writing integrations for every major model and developing a feel for how each behaved. For Rowan they ran their own internal tests across models, and by their account Claude's approach to agentic engineering kept producing the highest quality output and reliability. Adams said it clicked for him with Opus 4.5, which could complete complex tasks in a single pass.